One company fills both the operator role and the inference data processor role in each AWS offering of Claude. Where that company is AWS, the offering is Amazon Bedrock, whether the application calls `bedrock-mantle` or `bedrock-runtime`. Where that company is Anthropic, the offering is Claude Platform on AWS. This question of who runs the inference stack is the core distinction between the two products.